`Anthropic.Models.Messages` supplies the non-beta types that go with `client.Messages.*` in the Anthropic C# SDK for the Claude API. Vision, citations, search results, mid-conversation system messages, and request and response headers all work through this endpoint. A `MessageCreateParams` class also exists in the beta namespace, so these features take the non-beta one to match the client path.

```csharp
using Anthropic;
using Anthropic.Models.Messages;

AnthropicClient client = new();

var message = await client.Messages.Create(new MessageCreateParams
{
    Model = "claude-opus-5-6",
    MaxTokens = 1024,
    Messages = [ new UserMessageParam { Content = "Hello, Claude" } ],
});
```